A home-moving concierge runs in stages: quoting, booking, then tracking the van. Its code swaps the tool list at each stage, and every swap costs Claude Fable 5.1 the reasoning it built up earlier in the chat.

The cause is the prefix check in preserved thinking on the Claude API: a replayed `thinking` block is valid only if the conversation before it, tool definitions included, is unchanged. Adding or removing a plain tool is reported as `tool_set_changed`, and editing one as `tool_schema_changed`.

There are two ways to change what is available without that loss:

1. Freeze each tool's name, description and `input_schema` for the whole life of the conversation, and add or withdraw tools by reference.
2. Under the `inline-tools-2026-09-15` beta, append a `tool_addition` that carries the new definition, such as the van-tracking tool once a booking is confirmed.